A developer who wants the central type names of the Zoom Contact Center Android SDK finds seven of them under "Core Types" in the Android Reference Map of the partner-built Zoom plugin for Claude (anthropics/knowledge-work-plugins). Every name begins with the prefix `ZoomCC`, and four end in `Service`:

```
ZoomCCInterface
ZoomCCItem
ZoomCCContext
ZoomCCService
ZoomCCChatService
ZoomCCVideoService
ZoomCCScheduledCallbackService
```

The three names that do not end in `Service` are `ZoomCCInterface`, `ZoomCCItem` and `ZoomCCContext`.